Getting a Model Context Protocol (MCP) proposal in front of the Core Maintainers is the job of its sponsor, who makes sure that the SEP is presented at the Core Maintainer meeting, with author and sponsor presenting. The same person, a Core Maintainer or Maintainer, starts formal review when the proposal is ready by advancing its status from `Draft` to `In-Review`. Both duties are assigned by SEP-1850, the PR-Based SEP Workflow accepted on 2025-11-28.